A freelance translator, Tomasz, wrote an inbox rule that flags any subject containing "urgent" or "asap". It fires on marketing mail and misses a client who writes "we go to print tomorrow morning".

The listener-creator skill in Anthropic's email-agent demo (claude-agent-sdk-demos repository) addresses this kind of failure. It tells Claude, when writing listeners (TypeScript files that respond to email events), to default to AI classification with `context.callAgent()` rather than hard-coded keyword lists, unless the filter is purely identity-based. The skill shows the style to avoid:

```typescript
// AVOID: Hard-coded keyword lists (brittle and prone to false positives)
// const isUrgent = subject.includes("urgent") || subject.includes("asap");
```

The skill gives four reasons for the AI approach: it avoids brittle keyword matching, adapts to nuanced language and context, makes better decisions about urgency and categorization, and reduces false positives.